**How little Python does a schedule-lookup tool for Claude need?**

Looking up one day's events calls for a typed parameter, a short docstring with an `Args:` entry, and a string result. The event data is a dict, so `json.dumps` converts it to match the `-> str` annotation.

```python
@beta_tool
def list_calendar_events(date: str) -> str:
    """List all calendar events on a given date.

    Args:
        date: Date in YYYY-MM-DD format.
    """
    events = [{"title": "Existing meeting", "start": "14:00", "end": "15:00"}]
    return json.dumps({"events": events})
```

The line on top is `@beta_tool`, imported from `anthropic`, which makes the function usable by the Python SDK's beta tool runner.